**Q: I always figured Anthropic had no opinion on whether we feed personal data into Claude, as long as we're paying customers on the API. Wrong?**

Anthropic does have a stated position: it encourages its users not to use its products and services to process personal data. It lists that encouragement among the steps it takes to minimize the privacy impact on individuals, alongside not accessing password-protected pages, not bypassing CAPTCHA controls, and doing due diligence on licensed data.

For terms governing commercial offerings such as the Anthropic API and Claude for Work, consult Anthropic's Commercial Terms and Trust Center. Where Anthropic processes personal data on behalf of a commercial customer, that customer is the controller of the data.